**I use threshold compaction with Claude Haiku 5.5 and left `trigger` at its default. Should I change it?**

Yes. `trigger` is the token count for compaction at a token threshold, and it defaults to 150,000. That is above the 100,000-token prompt size at which Claude Haiku 5.5 on the Messages API starts charging 5 times as much for every token of the request.

Find the most your prompt grows from one request to the next, subtract that from 100,000, and set `trigger` slightly under the result. If the largest jump is 20,000 tokens, pick a value a little below 80,000. Anthropic tested turns of 10,000 tokens and found that a trigger of 90,000 cut cost per request by 70% compared with the default.